Two EBITDA figures for the same company and year can differ because they follow different definitions. A credit agreement's Consolidated EBITDA may allow addbacks, meaning amounts added back to earnings, that go beyond a company's own non-GAAP adjusted EBITDA. Transaction costs, changes in deferred revenue and other items that management treats as non-recurring are examples. This point is made, using Squarespace's FY2023 figures, in `analyst_note_synthetic.md`, a document labeled as synthetic and created for the knowledge wiki demo in the anthropics/claude-quickstarts repository.